Two kinds of conflicted request can still leave something changed in the beta Claude Tag API for Claude Enterprise organizations. A reply mode update may have gone through when the channel is shared among an Enterprise Grid's workspaces, and reading the channel shows whether it did. A channel setup request may have completed the setup itself, which the error code `slack_channel_set_up_settings_conflict` indicates. Apart from these cases, a `409` means that none of the requested changes were applied.